The ticket-deflector skill's refund-request example, part of Anthropic's Small Business plugin, includes a short sample reply signed with the owner's name. The reply apologizes for the damaged product and gives the exact amount of the full refund, which is USD 64.00 in the made-up data. It tells the customer when the money should appear on the original payment method, within 3–5 business days in the sample, and it thanks the customer.